Before connecting the practice's accounts to an assistant, the office manager of a dental clinic has two questions: could it change an entry in the books by mistake, and what happens to the numbers once the chat is over?

The Xero plugin's Claude marketplace listing answers both. Claude connects to Xero with read-only access, so it can look up figures while changes to the books are outside what the connection allows. On the second question, the listing states: "Any data retrieved is used only to respond to your questions and is never stored between sessions." For the manager, that means a question about this month's cash gets answered from Xero, and by the listing's account the retrieved figures are not kept for a later session.